ABC Legal, a U.S.-based legal document delivery company, tracked three results from its use of Claude as of July 2026. CTO Brandon Fuller and his team counted 50+ agents built with Claude Managed Agents in production. About 310 employees, spread across every department, were using Claude for daily work. For some agents, the cost of the human tasks they cover had fallen by up to about 50%, a figure measured before heavy optimization.